Permission modes in Claude Code, such as Manual (`default`), `plan`, and `auto`, control one question: does Claude ask you before it takes an action? They don't determine how far an action extends after it starts. That part belongs to the Bash sandbox and to outer isolation boundaries, such as a container or VM, which decide what a running action can reach. A typical Claude Code setup therefore pairs a permission mode with the isolation that the goal needs.